`shutdown()` in Anthropic's sample Python webhook handler for self-hosted Claude Managed Agents workers (beta) cancels every task in `inflight`, the set of running tasks, and then waits for them with `asyncio.gather`. This gives an in-flight work item the chance to upload changed memory files and remove its store directories before the process exits.

```python
inflight: set[asyncio.Task[None]] = set()


async def shutdown() -> None:
    for task in inflight:
        task.cancel()
    await asyncio.gather(*inflight, return_exceptions=True)
```